A logistics company runs a dispatch assistant on Claude Managed Agents. The team works on AWS for one region and Google Cloud for another, and wants live-typing replies in both dashboards. Before planning the work, the lead asks where this is offered and how mature it is.

The feature is event deltas, which preview an agent's response text while the model is still generating it. Event deltas are in beta and use the beta header `managed-agents-2026-04-01`. They are available, with beta status in each case, on four platforms:

- Claude API
- Amazon Bedrock
- Claude Platform on AWS
- Claude Models on Google Cloud (Anthropic managed)

Both of the team's clouds have an option on that list. On each one, the dashboard uses the beta header and opts in per stream connection with the `event_deltas[]` query parameter, for example with the value `agent.message`.